**Is everything back to normal after Resume agent?**

*I paused an agent that risk detection flagged in self-hosted Claude Managed Agents, fixed it, and resumed. I'm expecting stopped sessions to restart on their own and the pause to be over for good.*

Both expectations need adjusting. New sessions can start again, but a session that the pause stopped picks up at its next message. The resume isn't necessarily lasting either: if automatic pause is switched on for risk detection, the agent can be paused again by the next check. One more thing doesn't return, namely the sandboxes that the pause ended for all of the agent's sessions.